`marketplace_id` is an optional query parameter of the Claude API's List Plugins endpoint, `GET /v1/organizations/plugins`. It restricts the results to Plugins in a single plugin marketplace, named by an ID with the prefix `marketplace_`.

```
GET /v1/organizations/plugins?marketplace_id=marketplace_01HxQ3v9KpZ2mTn8RwLc4Ys7
```

The Plugins API is limited to Claude Enterprise organizations. It is not offered to Claude Platform (Claude Console) organizations or to organizations with HIPAA readiness enabled.